Documents kept in Downloads, Documents or Dropbox cannot be read by a project-scoped install of the ip-legal plugin, which sees only the current directory. To catch this early, Claude gives a single heads-up before the setup orientation whenever it notices that it is working inside a project instead of the user's home directory. The user chooses between staying project-scoped, which means moving files into that folder, and pausing to install user-scoped per QUICKSTART.md. In the home directory nothing is said. The ip-legal `cold-start-interview` skill in anthropics/claude-for-legal calls this the install scope check.